Get artifact metadata, a Compliance API endpoint for Claude Enterprise, reports `size_bytes` and `md5` for one version of a chat artifact. Both values are computed over the UTF-8 encoding of that version's text. The matching text is the `content` value in the JSON object that the artifact content endpoint returns, so run any comparison against that value and not against the full response body.